**From your lists or booleans to SDK options**

When you edit your lists in a breakout of Anthropic's agent-sdk-workshop repository, something has to turn them into SDK options for the agent. That translation is done by the Python function `_build_options()` in `02-breakouts/_shared/agent_base.py`. The guided demo takes three booleans rather than lists. The code that checks them and sets the SDK options directly is `build_options()`, found in `01-guided-demo/agent.py`.